**Choosing the workspace whose service accounts are listed**

The workspace to inspect is chosen in the URL itself when listing service account members with the Claude API. Its ID, a string, goes between `/workspaces/` and `/service_accounts`, as the shell variable does here:

```
https://api.anthropic.com/v1/organizations/workspaces/$WORKSPACE_ID/service_accounts
```

That segment is the `workspace_id` path parameter, the only one taken by the beta endpoint List Service Account Workspace Members. Archived workspaces are rejected with a 400 response.